**Troubleshooting: a tool finds no data for the arguments Claude Sonnet 5.5 sent**

*Applies to:* Claude API tool use with thinking, Anthropic Python SDK.

*Symptom:* a lookup tool such as `weather` has an entry for Paris, yet the call that Claude requested matches nothing.

*Diagnose.* Print what the response contains. Iterate over `response.content` and branch on `block.type`. A `thinking` block exposes `block.thinking` and `block.signature`, a `text` block exposes `block.text`, and a `tool_use` block (Claude's request to run a tool) exposes `block.name`, `block.input` and `block.id`. The response object itself has `id`, `stop_reason` and `model`.

```python
print(response.id, response.stop_reason, response.model)
for block in response.content:
    if block.type == "thinking":
        print(block.thinking[:150], bool(getattr(block, "signature", None)))
    elif block.type == "text":
        print(block.text)
    elif block.type == "tool_use":
        print(block.name, block.input, block.id)
```

*Cause 1: the argument is worded differently from the key.* Claude Sonnet 5.5 may pass "Paris, FR" where the data is keyed by bare city name. Normalize inside the tool with `location = location.split(",")[0].strip()`. A topic-based tool has the same issue: the Claude Cookbook's mock `news` tool lowercases the topic and matches loosely, so "London tech" and "technology news" both reach a category.

*Cause 2: the wrong function ran.* When several tools are offered, choose the function from `tool_use_block.name` and read that tool's own argument, as in `weather(tool_use_block.input["location"])` or `news(tool_use_block.input["topic"])`. For a name the application does not recognize, return `{"error": "Unknown tool"}`.

*Cause 3: the data really is missing.* Return a result anyway so that Claude has something to read. The Cookbook's `weather` mock ends with:

```python
return weather_data.get(location, {"error": f"No weather data available for {location}"})
```

Its `news` mock returns `{"headlines": ["No news available for this topic"]}` when no category matches.